**If Claude is off somewhere and Claude Tag read-only mode is on, adding Claude to a Slack channel never sets it up, correct?**

That holds for ordinary channels, but Slack Connect channels, the ones shared with another organization, are an exception. Adding Claude to one can set the channel up even where Claude is off. It happens when Claude can't confirm that a full member of your organization added it.

A channel set up this way appears in the Claude Tag API's list of channels and stores `restrict` as its guest policy (`guest_policy`). Manual changes to that policy in claude.ai or Slack are refused while read-only mode stays on. The Claude Tag API is in beta and offered only to Claude Enterprise organizations.